# Template: Commitments to Write Down Before a Claude App's Eval Is Scored

Eval hill-climbing improves a Claude-powered app in a loop: run a fixed eval, study the failures, change the app, and run again. Some decisions only mean something if they are made before results arrive. This template is filled in for a hypothetical research assistant.

**1. Off-limits content.** *The app owner has said the citation format must stay as it is.* A patch that edits it is rejected whatever it does to the score, because a gain bought by breaking a stated constraint is not an improvement.

**2. Proof that the eval is sound.** *Show that the mechanism being tuned is wired into the app, and rebuild the headline number from the raw per-case results.* Both proofs are due before round one. A disconnected mechanism or a mis-aggregated headline lets a team polish an artifact and ship nothing.

**3. Failure classes.** *Every attempt records refusal, harness-or-serving error, timeout, or genuine failure.* A safety refusal is not a capability failure, so refusal zeros get their own line. An attempt that the harness killed counts as neither.

**4. Scrub predicate.** This is the rule that picks out anomalous zeros. *Flag an attempt that completed with score 0 while its wall-clock time and request count sat far under the task's normal floor.* Fix the rule while no scores exist, and publish both raw and scrubbed figures.

**5. Execution environment.** *The runner and its dependencies stay pinned until the loop ends.* If the harness or serving platform alters environment reuse, batching or defaults partway through, rounds can no longer be compared. List the semantics that the eval relies on, such as one environment per case, and confirm each from run artifacts.